**Sensitivity of `prefix_diff.py` results**

`prefix_diff.py` reports `MATCH` or `MISMATCH` for each consecutive pair of recorded Claude API requests, helping locate edits that invalidate `thinking` blocks on preserved-thinking models such as Claude Fable 5.1. A mismatch comes with an attribution line that names the site of the change and quotes the changed content:

```text
tools: lookup_order description changed at char 23: "...order by id." -> "...order by id. Today is 2026-09-02."
```

Because the quoted text comes from unredacted captures of real conversations, the script's output is sensitive and should not be shared.